Of the three plugin marketplace CI actions in anthropics/claude-plugins-community, only one uses a secret, `ANTHROPIC_API_KEY`, and it turns into a graceful no-op when the secret has not been set. That action gives changed external plugins a Claude-based safety review, non-blocking by default, under the `contents: read` permission. Its name is `scan-plugins`, and it serves as the policy layer beside `validate-plugins` and `bump-plugin-shas`. The GitHub repository that hosts it is deprecated, according to its README.